# Practice problems on Claude's memory tool, with solutions

The memory tool lets Claude request operations on files under `/memories`, which your application runs. Its `view` command shows a file or a directory.

**Problem 1.** Using the Python SDK, give `claude-opus-5-6` memory stored in a local `./memory` folder without writing the tool-use loop.

*Solution.* Pass a `BetaLocalFilesystemMemoryTool` to the tool runner and call `until_done()`:

```python
import anthropic
from anthropic.tools import BetaLocalFilesystemMemoryTool

client = anthropic.Anthropic()
memory = BetaLocalFilesystemMemoryTool(base_path="./memory")

runner = client.beta.messages.tool_runner(
    model="claude-opus-5-6",
    max_tokens=1024,
    messages=[{"role": "user", "content": "Remember that standup moved to 10:00."}],
    tools=[memory],
)
final_message = runner.until_done()
```

**Problem 2.** A custom handler receives `view` for `/memories/team.txt`, which has two lines. Write the recommended result.

*Solution.* A header comes first. Numbering starts at 1, each number is right-aligned in 6 characters with space padding, and a tab precedes the content:

```text
Here's the content of /memories/team.txt with line numbers:
     1	Standup: 10:00
     2	Retro: Friday
```

In Python, `f"{n:>6}\t{line}"` produces one such row.

**Problem 3.** The store holds `/memories/team.txt`, `/memories/.draft`, and `/memories/node_modules`. Which of the three appear in a `view` of `/memories`, and in what format?

*Solution.* Only `team.txt` appears, because items starting with `.` and `node_modules` are excluded. The result opens with `Here're the files and directories up to 2 levels deep in /memories, excluding hidden items and node_modules:`. Every line after it carries a human-readable size such as `1.2M`, a tab, and a path, going no deeper than 2 levels.